Right endpoint, still a 400: when a Claude Compliance API request for a chat file or generated file fails format validation although the path suits that kind of ID, the ID itself is damaged. It was truncated or altered after the API returned it. The remedy is a fresh copy from the original response. This failure has the type `invalid_request_error` and shows up as `Invalid claude_file_id format` on `/v1/compliance/apps/chats/files/*` or as `Invalid claude_gen_file_id format` on `/v1/compliance/apps/chats/generated-files/*`.